An engineer inherits a ferry-booking assistant, a rising Claude API invoice and a folder of scored test conversations. Trying each saving by hand would take weeks.

The Claude API skill automates this in Claude Code with two commands, run in order. The first profiles where tokens go and applies the cost levers in sequence, caching first:

```text
/claude-api cost-optimize
```

The second runs the search for a cheaper configuration and should be started in the directory that holds the evaluation:

```text
/claude-api hillclimb
```

Anthropic measured the first lever of `cost-optimize` on the tau2-bench retail benchmark, using earlier models. The cache breakpoints it produced cut cost per task, and the pass rate fell by less than the spread seen between identical runs.